The test suite for a trivia-night hosting app includes shell scripts that call the Anthropic CLI, `ant`. During tests, the developer wants those calls sent to a stub server on her own machine, without editing every script.

The CLI has two ways to override the host it sends requests to: the `--base-url` flag and the `ANTHROPIC_BASE_URL` environment variable. The flag suits a single command. The variable fits her case, since the scripts inherit it from the environment:

```sh
export ANTHROPIC_BASE_URL=http://localhost:8080
ant models list
```

Scripts that pass `--profile <name>` need a second look. From `ant` 2.17.0, that flag makes a request ignore `ANTHROPIC_BASE_URL`, along with `ANTHROPIC_API_KEY` and `ANTHROPIC_AUTH_TOKEN`, so the variable won't redirect those calls to the stub. Naming the profile with `ANTHROPIC_PROFILE` leaves the variable in force. `ant beta:worker` ignores `--profile`.